While browsing Claude's catalog of apps, a freelance video editor named Olu notices that his project tracker appears as not installed, even though he used it yesterday. His first impulse is to add it again.

Doing that would leave him with a duplicate. In the Claude Connectors Directory, the catalog of MCP servers for Claude products, a listing shows as not installed after its provider updates the endpoint URL behind it. Olu's original connector still exists and still works on the older address, now labeled as custom. Adding the connector from the directory without removing the original gives him two connections: the original one and a new one on the updated endpoint. To end up with a single connection on the new endpoint, Olu removes the original first, then re-adds the connector from the directory and authenticates again.